A university IT administrator maintains a spreadsheet of the Claude organizations that departments run. A lab reports that its attempt to set one up went nowhere, and two older entries seem to have disappeared.

Organization lifecycle events in the Claude Compliance API address both puzzles. `org_creation_blocked` records that organization creation was blocked. `org_deletion_requested` records that deletion of an organization was requested, and `org_deleted_via_bulk` records that an organization was deleted through a bulk operation. The second type describes a request, while the third describes a deletion that took place.

He queries `GET /v1/compliance/activities`, which lists activities for the caller's parent organization, or for the organization itself if it has no parent:

```http
GET /v1/compliance/activities?activity_types[]=org_deleted_via_bulk
```